Pillar 0, Company profile, gathers team-level context in the in-house path of the litigation-legal `/cold-start-interview` skill (anthropics/claude-for-legal). It records the org or legal entity, industry, public/private/subsidiary status, regulated status, core jurisdictions (operational and frequent fora), headcount and legal team size, and the counsel's name and reporting line. It also lists key internal contacts (GC, CFO, HR lead, Comms, CISO, Board lit/audit chair) with names and when to loop them in. When another `-legal` plugin already has a populated `## Company profile` block, Claude is told to copy it rather than re-enter it.